Customize > Skills divides the skills list into three sections on Claude Team and Enterprise plans. Personal skills holds what you created or uploaded yourself. Shared with you holds skills that colleagues shared directly, and these stay off until you toggle them on. Organization skills holds skills published to the organization and skills the owner provisioned; you install these from the directory rather than enabling them from the list.